**Strict server tool: execution rule and exception**

A strict server tool, meaning a server tool in a Claude API request that uses strict mode (`strict: true`), runs only on a call that matches. If Claude's call to it doesn't match, the tool does not run on that call. One tool sits outside this rule, and that is code execution. Keep the exception in mind when reasoning about which tools ran after a mismatch.